The `container` parameter of a Claude Messages API request can name no more than 20 Agent Skills, which are folders of instructions, scripts and resources that Claude uses through the code execution tool. A second cap applies earlier, when a custom Skill (one you author yourself) is uploaded: its files may total at most 30 MB. That total covers every file in the bundle together and is measured uncompressed.